`terraform import` is supported by the `anthropic_federation_rule` resource of the Anthropic Terraform provider, which represents an authorization rule binding an external OIDC identity to Anthropic. The command takes the resource address followed by the ID of an existing federation rule. In the example below, `<federation_rule_id>` stands for that ID.

```shell
terraform import anthropic_federation_rule.example_federation_rule '<federation_rule_id>'
```